**Why a logged download link no longer opens**

A developer copies a cloud storage link from her telemetry to reproduce a failed fetch in Word, and finds part of it replaced, while another link's `token` parameter is intact.

In fetched addresses that Claude for M365 sends to a custom OpenTelemetry collector (Claude Enterprise or direct-provider deployments), the values of these query parameters become `REDACTED`, in any mix of upper and lower case: `AWSAccessKeyId`, `Signature`, `sig`, `X-Goog-Signature`, `X-Amz-Signature`, `X-Amz-Credential`, and `X-Amz-Security-Token`. An address carried as a parameter's value, as in a link rewritten by a mail filter, gets the same treatment, one level deep.

```
https://example.com/q3.pdf?sig=REDACTED&token=abc123
```

Every other parameter, other tokens and keys included, is recorded as written, like `token` above. To reproduce the fetch, she needs the original link from the user.